**knowledge-synthesis skill: uncertainty and conflict anti-patterns**

Two anti-patterns in the knowledge-synthesis skill, from the enterprise-search plugin of Anthropic's knowledge-work-plugins repository, concern trustworthiness. One is presenting uncertain information with the same confidence as well-supported facts; the other is presenting conflicting information without flagging the conflict. The skill's "Do" list tells Claude instead to flag confidence levels when appropriate, surface conflicts explicitly, and attribute all claims to sources.